Oluwaseun is adding a feature to the Anthropic SDK for TypeScript. She found a shared function that almost does what she needs and is tempted to paste a tweaked copy into her own folder. She also thinks storing some results might make things faster.

The design rules in the `CLAUDE.md` of anthropics/anthropic-sdk-typescript start by asking how the repository already does it. A new sibling follows the shape of the existing ones, and a shared helper is extended instead of copied into a feature's folder. A helper with only one caller is inlined. When she extracts a helper, every existing caller moves to it in the same PR.

Her idea about storing results has a condition attached. A cache is added only for a cost that has been measured, and the PR gives that number. Without a measurement, she leaves the cache out.